Polling `/v1/proposals/{chunk_id}` is not how an agent should learn a developer's decision in NVIDIA OpenShell (v0.1.2). The Policy Advisor guide points to a blocking call that holds for 1 to 300 seconds, 60 by default. If time runs out, the agent sees `timed_out: true` with `status: "pending"`. An approval comes with `policy_reloaded`, true or false according to whether the sandbox has yet loaded a policy that includes the approved rule. The call is:

```
GET /v1/proposals/{chunk_id}/wait?timeout=<seconds>
```